**My manager wants one line on why we'd bother hooking Claude up to Microsoft 365. What does Anthropic claim it's good for?**

Anthropic's claim is about context. In its October 16, 2025 announcement, the company said that by accessing your documents, communications and calendar through the Microsoft 365 connector, Claude "gains the context to collaborate more effectively." It listed three results for the user: help reasoning through complex problems, making informed decisions and taking action faster. For a one-line summary, you could say that, according to Anthropic, Claude collaborates better when it can see the Microsoft 365 material behind a question.